WAG, short for workload authorization grants, is a beta part of agent identity in self-hosted Claude Managed Agents. The server signs a short-lived JWT that identifies an agent and trades it at an authorization server for an OAuth access token. The feature is absent from release 0.17 and from every release before it. Those releases also can't start while the grant setting, `agent_identity.wag`, is set, so an operator rolling back to one of them has to remove that setting first.